**`onMixedAudioRawDataReceived`**

`onMixedAudioRawDataReceived(AudioRawData* data)` is a callback on `IZoomVideoSDKDelegate` in the Zoom Video SDK for Windows. It delivers the audio of all participants mixed together, passed in a single `AudioRawData` argument that holds raw PCM samples. The Zoom plugin's raw audio capture guide, in Anthropic's knowledge-work-plugins repository, describes it as best for recording an entire session.

```cpp
void onMixedAudioRawDataReceived(AudioRawData* data) override {
    // All participants mixed together
    // Best for recording entire session
}
```